`tfcompat`, the breaking-change tool in anthropics/terraform-provider-anthropic, has its own tests:

```sh
go test ./...
```

This runs the mutation table in `tfcompattest/toy_test.go` against the small provider in `internal/toy`. Each row of the table is one change together with the findings it must produce, and a row should be added for each new class of break the tool catches. The tests take about a minute and need Terraform 1.15.0 or later. They skip if `terraform` is not on the `PATH`.